Every quarter, a hospital facilities manager named Tom loses two evenings building a slide deck for the operations committee. Deciding the order of slides, arranging boxes, hunting for pictures and trimming sentences take longer than gathering the figures did.

Those four chores are the ones Gamma says it takes over. The Claude Marketplace listing for Gamma, a visual communication platform powered by Claude, says it can "dramatically reduce presentation prep." The user either describes the topic or connects source material, and Gamma handles structure, layout, imagery and copy. Tom could take either route: write a description of the quarter's maintenance work, or connect the report he already keeps as source material. Gamma would then organize the slides, lay them out, supply images and write the text. The size of the time saving is the listing's claim, and it gives no figure.